The gotchas file of Anthropic's social-content-engine skill (small-business plugin) states that Canva caps API usage at 100 requests per minute per token. It puts the cost of each design at about 5 calls, covering autofill, export and polling. By that arithmetic, a campaign of 10 calendar rows with 4 candidate designs per row generates 40 designs and roughly 200 API calls, and the file notes that parallelism makes the math worse.